A debate-practice app sends live rebuttals with `speed: "fast"` and sends post-round feedback to the same Claude model at normal speed. Its developer built one throttle for both, so a 429 on a rebuttal also pauses all feedback.

The two kinds of traffic need separate throttles. Requests with `speed: "fast"` use fast mode, which has its own rate limits, apart from the standard ones, on every model with fast mode. Exceeding a fast mode rate limit returns a 429 with a `retry-after` header, which gives the seconds to wait before retrying.

Ramp limits, which cap how quickly token usage on a model can grow, are split too: fast mode usage has ramp limits separate from standard-speed usage of the same model. Fast mode is in research preview for Claude Opus 5 and isn't available on Claude Platform on AWS.